**Q: We finished moving accounts into our Claude for Teachers organization. What about teachers we hire next semester?**

Teachers who join later sign in with SSO (single sign-on) and land directly in your Claude for Teachers organization. The 30-day migration is for Claude accounts that already exist on your email domain. Direct sign-in follows from the earlier setup step, in which the admin connects the district's identity provider, turns on Require SSO, and turns on just-in-time (JIT) or SCIM provisioning for automatic account creation. Email invitations are disabled once automatic account creation is on, so point new hires to SSO sign-in.